When an agent works on an employee's behalf, in systems that employee authorized, accountability for the outcome stays with the person at the keyboard. Anthropic Deputy CISO Jason Clinton places this arrangement at the human operator end of his agentic identity spectrum, opposite single-purpose service accounts such as Anthropic's incident response agent. His case study for it increasingly runs in the cloud and has, in his view, a straightforward threat model, since it amounts to Claude Code run locally or within a hosted interface. The product is Claude Cowork.